**What goes in `CustomToolUseID`**

In the Anthropic Go SDK's beta support for Claude Managed Agents, `CustomToolUseID` names the call that a custom tool result answers. It belongs to `BetaManagedAgentsUserCustomToolResultEventParams` and holds the event ID of the `agent.custom_tool_use` event, which looks like `sevt_abc123`. Only answer a call after checking its `evaluated_permission`: confirm an `ask` before the tool runs, and never run or answer a `deny`.

```go
OfUserCustomToolResult: &anthropic.BetaManagedAgentsUserCustomToolResultEventParams{
    CustomToolUseID: "sevt_abc123", // ID of the agent.custom_tool_use event
    Content: []anthropic.BetaManagedAgentsUserCustomToolResultEventParamsContentUnion{{
        OfText: &anthropic.BetaManagedAgentsTextBlockParam{Text: "Build succeeded."},
    }},
},
```